**`tool_result` screenshots and the image limits**

A `tool_result` carrying a screenshot is treated differently by the Claude API depending on the tool version. Under `computer_toolset_20260801` or `browser_toolset_20260801`, a screenshot above the model's long-edge or visual-token limit is rejected and no resize takes place. Under earlier computer tool versions, it is downscaled as any other image would be. The recommended handling is identical for both: shrink the screenshot to a size that fits before returning it, then scale Claude's coordinates back up to the real screen.